A recycling company is rolling out a sorting-report writer in three spots: one Kubernetes cluster that runs SPIRE, a second cluster that doesn't, and a physical server at the plant with SPIRE Agent installed. The developer wants each copy to reach the Claude API using an identity its environment already provides.

Two flavors of Workload Identity Federation (WIF) cover this. For the cluster running SPIRE, WIF with SPIFFE fits: pods fetch a JWT-SVID, a signed JWT carrying their SPIFFE ID, and present it to Anthropic's token-exchange endpoint. The plant server uses the same approach, since SPIRE-based federation applies anywhere SPIRE Agent runs, meaning Kubernetes pods, virtual machines and bare-metal hosts.

For the cluster without SPIRE, the option is WIF with Kubernetes, which authenticates with the cluster's native projected service-account tokens.